**A reviewer flagged this line in my Python chat loop, which has compaction enabled: `messages.append({"role": "assistant", "content": reply_text})`. What's wrong with it?**

That line throws away everything except the text. Compaction is the Claude API's beta feature that summarizes earlier context server-side once input tokens reach the trigger (150K by default). When it runs, the response includes a `compaction` block, and that block must be passed back on subsequent requests. A plain string can't carry it.

Store the full content list, and extract the text separately for display:

```python
messages.append({"role": "assistant", "content": response.content})
reply_text = next(block.text for block in response.content if block.type == "text")
```

Do this on every turn, since compaction triggers automatically as context grows. The feature uses the `compact-2026-01-12` beta on Fable / Mythos 5/5.1/5.2, Opus 4.6+ and Sonnet 4.6+.